**Backup models and an allowlisted Default in Claude Code**

For times when the primary model is overloaded, Claude Code can be given backup models, which are named in `fallbackModel`. A separate need is making sure that the Default option under `/model` stays within the `availableModels` allowlist, and `enforceAvailableModels` handles that. Either key is accepted in `~/.claude/settings.json`, `.claude/settings.json`, `.claude/settings.local.json`, or managed settings.